The TheySaid plugin for Claude launches AI usability tests against three kinds of target. The first is a live URL, the second is a Figma prototype, and the third is a design built in a tool like v0, Bolt or Lovable. Those three tools are given as examples in the plugin's Claude marketplace listing, introduced with the words "tools like".